When you message Claude one-to-one in Slack, or hand it a task of your own in a channel, Claude Tag can draw on your personal tools. You choose which of them apply, and you do so from your own claude.ai account. The place for that choice is the **Your connectors** page, found at `claude.ai/customize/connectors/yours`.